Two teams at an e-bike manufacturer share a single alert URL registered with Anthropic. The security team's deploy script subscribes it to key alerts and the data team's script subscribes it to bucket alerts. Whichever script ran last seems to win.

It does win. When an update to an organization webhook endpoint (a beta feature of the Claude API) contains a non-empty `enabled_events`, that list replaces the endpoint's entire set of event types, with no merging. Any script calling `POST /v1/organizations/webhooks/{webhook_endpoint_id}` with `anthropic-beta: webhooks-2026-10-07` should send the complete set:

```json
{
  "enabled_events": [
    "external_key.failed",
    "external_key.recovered",
    "external_storage.failed",
    "external_storage.recovered"
  ]
}
```

A script can `GET` the endpoint first to see its current types. An empty list is the exception and leaves the existing types in place.